When stored archives have to be processed asynchronously, the partner-built Zoom plugin for Claude says to use Zoom Scribe in batch mode. That advice comes from an example titled "Batch Job + Webhook Pipeline", which belongs to the plugin's scribe skill. To find it, open the anthropics/knowledge-work-plugins repository that Anthropic publishes on GitHub, go to the plugin directory `partner-built/zoom-plugin`, and look for `skills/scribe/examples/batch-webhook-pipeline.md`.